**Fields for one tab in the browser state report? Python, Anthropic SDK.**

Four of them: `tab_id`, `title`, `url` and `active`. The state report is what a custom driver for Claude's browser use tool returns from `_browser_state`, and its `tabs` list holds one entry per open tab. With the browser toolset class (beta), Anthropic's example builds each entry using `BetaBrowserStateTabEntryParam`, which is imported from `anthropic.types.beta`:

```python
from anthropic.types.beta import BetaBrowserStateTabEntryParam

# inside _browser_state
tabs = [
    BetaBrowserStateTabEntryParam(
        tab_id=tab.id,
        title=tab.title,
        url=tab.url,
        active=tab.id == self.backend.active,
    )
    for tab in self.backend.tabs()
]
```

`self.backend` stands for your own wrapper around a browser automation library. The `active` value is a comparison, true for the tab whose ID matches the one your backend treats as active.